"We signed with Anthropic, so can we send real records now?" asks a developer on a home nursing agency's shift-handover app. The notes contain protected health information (PHI), and the app uses Claude in Microsoft Foundry on a deployment hosted on Azure.

One signature isn't sufficient. HIPAA readiness is Anthropic's arrangement for organizations handling PHI, and Claude in Microsoft Foundry is an eligible service when the customer has:

- a Business Associate Agreement (BAA) with Anthropic
- the HIPAA configuration enabled on the Azure subscription
- for deployments hosted on Azure, a BAA with Microsoft

The agency's deployment is hosted on Azure, so all three apply, and two remain to be confirmed. Even once they are in place, Claude Code through Microsoft Foundry isn't covered and PHI stays out of those sessions. Other exclusions should be checked before sending PHI.